The Claude Code Dev Container Feature, the `features` entry that installs Claude Code into a dev container, always installs the latest release. Pinning a version for reproducible builds therefore means not using the feature. Install Claude Code from the Dockerfile with the command below, where `X.Y.Z` stands for the version you want, and set `DISABLE_AUTOUPDATER` to `1` in the `containerEnv` object of `devcontainer.json`.

```
npm install -g @anthropic-ai/claude-code@X.Y.Z
```